**Memo to a product manager: where engineering will look before promising a faster assistant**

You asked whether our Claude API support assistant can answer sooner without a larger bill. Before estimating, we will read the current Claude Platform documentation. Its English pages sit under `https://platform.claude.com/docs/en/` on platform.claude.com, and the links below end in `.md`, which makes them return Markdown that we can paste into the ticket.

**Speed.** Latency, the delay users notice, is treated in three places.

- Reduce Latency (`https://platform.claude.com/docs/en/test-and-evaluate/strengthen-guardrails/reduce-latency.md`) lists ways to cut latency and says how to measure it. We will take a measurement first so that later changes have a baseline.
- Models Overview gives comparative latency across the Claude models, which bears on whether a different model deserves a test.
- Cost Optimization, despite its title, explains how to tell the model that time matters and how to show it the time elapsed.

**Spend.** That last page, at `https://platform.claude.com/docs/en/about-claude/models/optimizing-for-cost-and-intelligence.md`, is also our reference for the bill. We expect to use its cost-per-task comparisons between effort levels and between models, its cache and batch savings, and its other measured cost levers. Budget controls and multi-model guidance are there as well.

**Availability.** Either reading may suggest a feature that we have not adopted. In that case we will check `https://platform.claude.com/docs/en/build-with-claude/overview.md`, the Features Overview, which gives each Claude Platform feature's purpose and where it can be used. A feature enters the estimate only after that check.

You will get the baseline and a short list of options once the reading is done.